WiX Stores Sales & CRO - Automations.app is a plugin listed in the Claude marketplace, under claude.com/marketplace/plugins. Its listing describes its main job in one line: "Audit a Wix Stores URL to find what’s costing your store sales." The starting input is therefore the address of a Wix Stores shop, and the goal is to identify what is losing that shop orders. CRO in the name stands for conversion rate optimization.